**Q: Our org's TRES Finance MCP schema doesn't seem to have the rollup preview query. Is the review skill just stuck then?**

It has a fallback. The tres-rollup-review skill in the TRES Finance plugin for Claude Code tells Claude to confirm with `validate_query` or `introspect` that `subTransactionRollupRulePreview` is missing from the schema. If so, it runs a single count query of the form `subTransaction(... excludeRollups: true ...)` that applies every one of the rule's filters and selects only `totalCount`. This number is slightly less precise than the engine preview, because it does not exclude the current incomplete period or the buffer tail. The skill instructs Claude to say so when reporting the number and to keep the `~` prefix on it.